# Billing errors that arrive inside a stream

An HTTP status is sent before a streamed body, so it can't report a failure that happens partway through. This matters for linked billing, the beta Claude API feature through which an OAuth app bills a customer's linked Claude organization. One of its error codes, `linked_organization_billing_unavailable`, can cut a reply that Claude has already begun, usually because the organization's credit ran out. By then the client has received `200`, and the only notice is in the stream itself.

The form of that notice depends on the endpoint.

| Endpoint | How the error arrives | What to match |
| --- | --- | --- |
| `/v1/messages` | An `error` event | `error.type` is `billing_error`, and `error.details.error_code` is `linked_organization_billing_unavailable` |
| `/v1/chat/completions` | A last `data:` line holding an OpenAI error object | `error.code` is `billing_error`, and no `[DONE]` follows |

For `/v1/messages`, the Anthropic SDK's error class for status `402` does not catch the event. In Java and PHP that class is `PaymentRequiredException`, and in C# it is `AnthropicPaymentRequiredException`. A program that relies on it alone has no handling for the cut. For `/v1/chat/completions`, the specific linked billing code isn't sent at all, so a client reads the error object on the final line.

The charge follows what was completed. The reply that was cut is paid for by no one. Steps that finished earlier in the same request are a separate matter: if Claude completed a turn before a web search and the cut came later, the customer pays for that completed turn. A request that the Claude API refuses before any reply starts bills no one.